Whether a rate-limited scheduled run gets another chance on self-hosted Claude Managed Agents depends on how frequent the schedule is. A schedule that runs more often than once an hour, say every 15 minutes, is not retried. For other scheduled deployments, a temporary error leads the server to retry at 2-minute intervals for as long as an hour.